**I'm a little nervous about letting an AI touch our office bookings. With the Robin (Workplace) integration, Claude asks before it actually books or cancels something, right?**

Yes, according to the Robin (Workplace) listing. It states that within this integration Claude "confirms before booking, changing or cancelling anything, and always shows a draft's changes before publishing to the live floor plan." The listing thus describes two checkpoints. For desk reservations, you confirm before a booking is made, altered or cancelled. For scenario planning, where seat assignments are drafted separately from the live floor plan, the draft's changes are displayed before they are published.